# Code review: an MCP Registry login script that mixes two key types

**Submitted change.** This Bash script logs in to the official MCP Registry (in preview) by DNS authentication with the `mcp-publisher` CLI. The author says `key.pem` holds an ECDSA P-384 key.

```bash
MY_DOMAIN="example.com"
PRIVATE_KEY="$(openssl pkey -in key.pem -noout -text | grep -A3 "priv:" | tail -n +2 | tr -d ' :\n')"
mcp-publisher login dns --domain "${MY_DOMAIN}" --private-key "${PRIVATE_KEY}"
```

**Comment 1.** These lines are the Ed25519 login. The `openssl pkey` and `grep -A3` extraction, followed by a command with no `--algorithm` flag, is correct for an Ed25519 key on OpenSSL 3.0 or later. It does not match the key in this repository.

**Comment 2.** The ECDSA P-384 version switches to `openssl ec`, uses `grep -A4`, and adds `--algorithm ecdsap384`:

```bash
PRIVATE_KEY="$(openssl ec -in key.pem -noout -text | grep -A4 "priv:" | tail -n +2 | tr -d ' :\n')"
mcp-publisher login dns --algorithm ecdsap384 --domain "${MY_DOMAIN}" --private-key "${PRIVATE_KEY}"
```

**Comment 3.** The ticket mentions HTTP authentication as an alternative, where a hosted file replaces the TXT record. From scratch with ECDSA P-384, the key and file are produced like this:

```bash
openssl genpkey -algorithm EC -pkeyopt ec_paramgen_curve:secp384r1 -out key.pem
PUBLIC_KEY="$(openssl ec -in key.pem -text -noout -conv_form compressed | grep -A4 "pub:" | tail -n +2 | tr -d ' :\n' | xxd -r -p | base64)"
echo "v=MCPv1; k=ecdsap384; p=${PUBLIC_KEY}" > mcp-registry-auth
```

Once that file is hosted at `/.well-known/mcp-registry-auth`, keep the `PRIVATE_KEY` line from comment 2 and change only the method:

```bash
mcp-publisher login http --algorithm ecdsap384 --domain "${MY_DOMAIN}" --private-key "${PRIVATE_KEY}"
```

An Ed25519 key would use the `openssl pkey` extraction and `mcp-publisher login http --domain "${MY_DOMAIN}" --private-key "${PRIVATE_KEY}"`.

**Verdict.** Changes requested: apply comment 2.